**Q: Can I brand the connection name shown in the Claude Desktop window through our device profile? We're on Claude for Government.**

The keys that name the connection in the app's window are `deploymentDisplayName` and `deploymentDisplaySubtitle`, but you should leave both unset in a Claude for Government profile. Claude Desktop discards them once it downloads the user's configuration after sign-in, so whatever you enter does not last past that point. To connect the app, the profile needs only `bootstrapUrl`, `disableDeploymentModeChooser`, and, on Claude Desktop 4.16336.0 or later, `deploymentMode`. Claude for Government supplies everything else per user after sign-in.